# How to finish Claude Tag setup after pairing Slack

Claude Tag puts Claude in your Slack channels on a Team or Enterprise plan. Step 1 of setup pairs your Slack workspace with your Claude organization. The steps that follow are on claude.ai under Organization settings › Products › Claude Tag.

**Step 2. Connect GitHub.** You see this step if your GitHub organization doesn't have the Claude GitHub App yet. An owner of the GitHub organization installs the app from here. You may skip it, then install the app and grant repositories later.

**Step 3. Buy usage credits.** Claude Tag's channel messages and tool actions draw from your organization's usage balance. To load it:

1. Type an amount of $5 or more.
2. Confirm the total.
3. Press `Buy now`, which charges your saved card.

Skipping is allowed here too, and you can fund the balance afterward from the Usage page. Claude Tag stays silent in channels until you do.

**Step 4. Launch Claude Tag.** If the screen lists public channels, select one or more, because `Launch Claude Tag` is unavailable until at least one is chosen.

Next, look at the `Let members know they can now tag Claude` toggle, which you get unless you paired a whole Slack Enterprise Grid. It starts switched on, and it has Claude Tag send each member a direct message saying it's available. Those messages don't count toward billing. Turn the toggle off until your pilot channel is running well and you want wider adoption.

Then press `Launch Claude Tag`. If you leave the page before launching, the pairing is saved but your choices on the Launch step are not.